**New to this: how can I tell who sent a message that Anthropic flagged?**

Look at the `actor` field of the review item that `GET /v1/compliance/review/items/{item_id}` returns in the Claude API's beta Compliance API. It names who the message is attributed to, and is null when no sender was recorded. Its `type` tells you which kind of sender you have:

- `user_actor`: a user, with `user_id` and `email_address`.
- `api_actor`: an API key, with `api_key_id`, used when the message is attributed to neither a user nor a service account.
- `service_account_actor`: a service account, with `service_account_id` (`svac_...`).
- `federated_actor`: a cloud identity from AWS or Google Cloud.

Additional types can appear later, so accept ones you don't recognize.